A team lead at a logistics company has a training budget and three people asking about AI: an office manager who wants help with email, a designer, and a software engineer who maintains the customer-facing tracking app and wants to make it smarter. The lead has found the Claude Academy course "Claude with Amazon Bedrock" and wonders whom to send.

The engineer is the right choice. The course names its audience as developers who want to add AI features to their apps, which describes that engineer's goal exactly. It expects proficiency in Python programming, and its content is development work, such as making API calls, implementing tool use and building RAG (Retrieval Augmented Generation) pipelines with Claude on AWS.